Midway through the semester, a law school's IT specialist connects a new document system for a clinic, and the supervising professor doesn't want to repeat the whole setup just to register it. The legal-clinic plugin in Anthropic's claude-for-legal repository has an argument for this case, meant for use after adding or removing an MCP connector:

```
/legal-clinic:cold-start-interview --check-integrations
```

It re-runs only the integration-availability check (Clio, document storage) from Part 0, the interview's opening stage. It updates `## Available integrations` in `~/.claude/plugins/config/claude-for-legal/legal-clinic/CLAUDE.md`, the clinic's context file. The role, the ethical preconditions, the supervision style and the practice-area templates are left untouched, so the professor's earlier answers stay as they were.